**Claude Tag support in the Anthropic Java SDK, versions 3.3.0 to 3.9.0**

Claude Tag endpoints for Claude Enterprise organizations entered the Anthropic Java SDK in version 3.3.0 (2026-10-23). Version 3.8.0 (2026-11-10) followed with `reply_mode` in Claude Tag Slack channel settings, and with Claude Tag metrics in the analytics summaries and users reports. Version 3.9.0 (2026-11-16) added Update Bundle, an operation that sets a Claude Tag Bundle's instructions, and began returning instructions on Bundle.